A real-estate chatbot always displayed the first item of each reply, and after a beta header change that item is sometimes a list of tools with no message in it. The bot uses the MCP connector (beta), the Messages API link to remote Model Context Protocol servers. With `mcp-client-2026-09-15` or `mcp-client-2026-11-21`, a response can begin with `mcp_tool_listing` blocks, one for each server the API asked for its tools. Reading `content[0]` therefore doesn't reliably return the wanted block.

Select blocks by their `type` field. In the Python SDK, where `first` is a response from `client.beta.messages.create` with an unpinned toolset, this finds the listing:

```python
listing = next(block for block in first.content if block.type == "mcp_tool_listing")
```

The same comparison locates other blocks, such as `mcp_tool_result`, wherever they fall in the response.